A TLS-inspecting proxy is the cause to investigate when dictation or the Cloud tab fails in the Claude Code VS Code extension and you are working behind a proxy. Three messages belong to this case. One is `Dictation error:`, and the other two concern cloud sessions, worded as `Cloud sessions could not be loaded` or `Couldn’t load cloud sessions`.